Samir maintains an open-source library and lets Claude Code handle routine version control. With Bash sandboxing on, Claude's shell commands run in a sandbox that limits where they can write, and several Git operations have stopped with errors. He has been asking Claude to retry them, without success.

Each of these errors has its own fix in Claude Code:

| Error | Fix |
| :- | :- |
| `gpg: signing failed: No secret key` | Commit outside the sandbox |
| `unable to unlink old` | Finish outside Claude Code |
| `could not lock config file .git/config` | Run the command outside Claude Code |
| `Unable to create '…/index.lock'` | Restart at the repository root |

To see which error he has, Samir presses `Ctrl+O`, which opens the transcript viewer and lets him read the failed command's message.